A leftover Claude API key gets sent to your model gateway in place of the token you configured, if a self-hosted Claude Managed Agents server on the default provider still has that key. Delete it as you add the token: from `.env` on Docker Compose, or from the `cma-server-upstream` Secret on Kubernetes (named differently under `earlierNames: true`). The variable to delete is `ANTHROPIC_API_KEY`, and the token belongs in `ANTHROPIC_AUTH_TOKEN`. Alternatively, the gateway's credential can go in `ANTHROPIC_API_KEY` itself. In both cases the gateway's address goes in `ANTHROPIC_BASE_URL`.